Every Claude call in a hotel concierge chat service is supposed to pass through a hand-written helper that prints the outcome. New contributors keep calling the client directly, so their requests go unrecorded.

Middleware in the Anthropic Rust SDK (beta) moves that logic onto the client, where it runs around each request. `middleware::from_fn()` takes an async closure with two arguments, `request` and `next`. The closure calls `next.run(request).await?` to get the response, does its own work, and returns `Ok(response)`. The client builder's `middleware()` method attaches it:

```rust
let log = middleware::from_fn(async |request, next| {
    let response = next.run(request).await?;
    println!("{}", response.status());
    Ok(response)
});
let client = ClientBuilder::from_env().middleware(log).build()?;
```

Any request made with this client now prints its status, whoever wrote the call, and the helper function can be retired.